An agent for a crossword-puzzle generator has two jobs: filing issues on the public puzzle-format project and opening pull requests on the private generator. Its owner has an old all-access GitHub key lying around and is tempted to reuse it.

Tokens given to Claude Managed Agents (beta header `managed-agents-2026-04-01`) should be fine-grained personal access tokens with the minimum required permissions. A token with broad access to the GitHub account is the kind to avoid, which rules out the old key.

The required scope depends on the action. Cloning a private repository needs `repo`, and so does creating a pull request. Reading issues and creating issues need `repo` for private repositories, or `public_repo`. For the crossword owner, `public_repo` covers issue work on the public project, while cloning the private generator and opening pull requests call for `repo`.